**Design note: two separate surfaces for agents on Amazon Bedrock**

An agent on Amazon Bedrock can be built on the Messages API through the `bedrock-mantle` endpoint of Claude in Amazon Bedrock, or on Claude Managed Agents. Their feature and region rules are separate, so the design should treat them apart.

**Messages API on `bedrock-mantle`.** Tool use works here. The agent can draw on the Text editor, Memory, Computer use, Browser use and Bash tools. It cannot use server-side tools, which rules out web search, web fetch, code execution and advisor. The MCP connector, programmatic tool calling and Agent Skills are likewise unavailable on this endpoint.

**Claude Managed Agents.** This product is available on Amazon Bedrock with its own endpoint, client, setup and permission policy defaults. The restrictions listed above describe `bedrock-mantle` and do not cover Claude Managed Agents. What is unavailable for Claude Managed Agents on Amazon Bedrock is documented separately and has to be checked there.

**Regions.** The Messages API region table has 27 regions and says nothing about Claude Managed Agents, which runs in 14:

- Asia Pacific: `ap-northeast-1`, `ap-northeast-2`, `ap-south-1`, `ap-southeast-1`, `ap-southeast-2`
- Europe: `eu-central-1`, `eu-north-1`, `eu-west-1`, `eu-west-2`
- Americas: `ca-central-1`, `sa-east-1`, `us-east-1`, `us-east-2`, `us-west-2`

A team based in `eu-west-3` (Paris), for example, finds the Messages API available in its region but must look to another region for Claude Managed Agents.